Dara builds automation for a studio that publishes browser games, and she wants a test character to keep walking right for three seconds. A single tap on the arrow would move it only one step; the key has to stay pressed and then come back up.

The browser toolset in the Claude Messages API has an action for this called `hold_key`, whose input type is `BrowserHoldKeyInput`. The key or key chord stays held down for the given duration and is released when that time is up. Dara does not need a second vocabulary for it, because `hold_key` follows the browser `key` action: identical key names, and the same "+" syntax for joining a modifier to a key. A chord written as "ctrl+a" for `key` is written the same way when it is held.